**Naming the IAM role for a Bedrock agent in Terraform**

To tell Terraform which IAM role belongs to a Managed Agents agent on Amazon Bedrock, you supply the role's ARN, a string limited to 2048 characters, such as "arn:aws:iam::123456789012:role/my-agent-runner". The Anthropic Terraform provider takes this value in `role_arn`, which the schema marks optional. It sits under `aws_role`, the attribute that `execution_identity` requires in the `anthropic_beta_bedrock_agent` resource.

```terraform
execution_identity = {
  aws_role = { role_arn = "arn:aws:iam::123456789012:role/my-agent-runner" }
}
```